**Unlink endpoint is no use after an archive**

*Operator account got archived. Tried unlinking customers through the API like always. Not happening. Why?*

The unlink endpoint needs the operator service account, and yours is archived. For a Linked billing app (beta), where customers pay for your product's Claude usage through their own Claude organization, recovery begins with unlinking each linked customer in the Claude Console.

Talk to your customers before you click anything. Each one has to link again, and that takes a person with the Admin or Billing role at the customer. Agree on a time with them first, then unlink in the Console, and only then go on to create and select the replacement operator service account.